**Why idle connections break long Messages API calls**

A non-streaming call to the Claude Messages API depends on one network connection staying open until the response arrives. Some networks drop idle connections, and the period after which they do so varies. When that happens, the request can fail or time out, and the caller receives no response from Anthropic at all. A large `max_tokens` value is the setting to watch: avoid it unless the request uses the streaming Messages API or the Message Batches API. Both deserve consideration for any long-running request, and especially for one that runs over 10 minutes.

The Message Batches API addresses the network risk by changing how results are collected. The application polls for them, so an uninterrupted connection is not required. Since networks differ in reliability, this is a practical way to manage the chance of a network problem.

A lower-level measure is TCP keep-alive, an option set on the socket. Developers who build a direct API integration can set it to reduce the impact of idle connection timeouts. The benefit applies on some networks, so it does not replace streaming or batching for very long work.

Users of the Anthropic SDK get two related behaviors without writing them. The SDK sets the TCP keep-alive socket option on its own, and it validates that a non-streaming Messages API request is not expected to exceed a 10-minute timeout.